Streaming a response with thinking from Claude Mythos Preview, or from a Claude 4.7 or later model, yields `thinking_delta` events without any text by default. That is the effect of the thinking display setting's `"omitted"` value. A developer who wants a summary of Claude's reasoning in the Messages API stream uses `"summarized"` as the display value. When the summary shows up varies by model: during the thinking on some, once the reasoning has finished on others.